Someone who keeps books in QuickBooks Online or Xero and wants to work with invoices, bills, reports and reconciliations from Claude can find a plugin for that purpose in the Claude marketplace on claude.com. It supports both looking up accounting data and updating it. The marketplace entry, which carries an "Add to Claude" link, is titled NumbersGame MCP.